**The Sumo Logic Plugin for Claude: An Overview**

Sumo Logic is one of the plugins listed in the Claude marketplace. Once it is added, it connects Claude to a Sumo Logic environment, and the user works with that environment through natural language. The listing names four activities: querying logs, investigating security insights, searching alerts and managing operational dashboards. It presents them under four capability headings, which are Log Search, Cloud SIEM, Alerts and Dashboards.

The connection has one account requirement. The user needs a Sumo Logic account on which MCP Server access is enabled, where MCP stands for Model Context Protocol. That access is enabled by default. For authentication, the plugin supports OAuth 2.0, and its endpoints are regional and specific to the deployment.

Behind the four capabilities is a set of tools, the named operations that the plugin makes available to Claude. The listing shows 20 of them. Nineteen follow a common naming pattern, in which a prefix is joined to an operation name by three underscores, as in `log-search___runLogSearch` or `alerts___alertsSearch`. Six prefixes occur: `alerts`, `dashboards`, `discovery`, `insights`, `log-search` and `rules`. The twentieth tool, `x_amz_bedrock_agentcore_search`, carries none of those prefixes and stands outside the pattern.